A thesis student has compared two clusters of cells and holds a long results table with a row for each open region. Her advisor wants only the regions that count as meaningfully different, and she needs a rule.

The scvi-tools skill in Anthropic's Bio-Research plugin applies a two-part rule in its reference for PeakVI, a deep generative model for single-cell ATAC-seq data. A differentially accessible peak is treated as significant when the `is_da_fdr_0.05` column is true and the absolute value of `lfc_mean` is greater than 1. Both conditions must hold. With `da_results` as the output of `model.differential_accessibility`, the filter reads:

```python
da_sig = da_results[
    (da_results['is_da_fdr_0.05']) &
    (abs(da_results['lfc_mean']) > 1)
]

print(f"Significant DA peaks: {len(da_sig)}")
```

Because the rule takes the absolute value, peaks with `lfc_mean` above 1 and peaks below -1 both pass.